# Decision guide: where can the browser use tool run?

The browser use tool (`browser_toolset_20260801`) lets Claude navigate and interact with webpages in a browser your application operates. Work through these questions before choosing a platform and model.

**1. Which API are you building on?** The tool is offered through the Messages API, on select models. Claude Managed Agents does not have it, so a browser use project needs Messages API requests.

**2. Are you on the Claude API, Claude Models on Google Cloud (Anthropic managed or Google managed), or Microsoft Foundry (hosted on Anthropic)?** These share one list of 14 models:

- Claude Fable 5.2, Fable 5.1 and Fable 5
- Claude Mythos 5.2, Mythos 5.1 and Mythos 5
- Claude Opus 5.6, Opus 5.5, Opus 5 and Opus 4.8
- Claude Sonnet 5.6, Sonnet 5.5 and Sonnet 5
- Claude Haiku 5.5

**3. Are you on Amazon Bedrock?** Ten models are supported: Claude Fable 5.1, Fable 5, Mythos 5.1, Mythos 5, Opus 5.5, Opus 5, Opus 4.8, Sonnet 5.5, Sonnet 5 and Haiku 5.5. Compared with the Claude API, Fable 5.2, Mythos 5.2, Opus 5.6 and Sonnet 5.6 are absent. Amazon Bedrock (bedrock-runtime) is a separate platform entry with its own model list.

**4. Where does the data go?** The browser session, its downloads and any uploaded files remain in your environment. Screenshots, page text and tab state that you return become API request content. The standard retention policy covers that content, or your zero data retention (ZDR) arrangement if you have one. The tool is ZDR eligible, with restrictions that apply to Covered Models.